Finance asks why a data-warehouse query agent's input token counts rose slightly once its long queries stopped blocking the conversation. The developer's own messages barely changed.

The agent adopted async tools on the Claude Messages API: a slow call gets a `tool_result` with `status: "running"`, and a late result follows. The API adds two kinds of text of its own:

| Added text | Where | Effect |
| --- | --- | --- |
| Short text | Running results and late results | Counts toward input tokens |
| A short paragraph, possibly | System prompt, when the wait tool is in `tools` | Not counted as input tokens, but uses some of the context window |

The first row explains the increase. In a late result, the addition includes one or two tokens per line of output. The application neither writes nor parses any of this text, so its code needs no change.